**`ip_allowlist_too_many_changes`**

`ip_allowlist_too_many_changes` is an HTTP status 400 error of the Claude API's beta IP Allowlist, which manages an organization's list of IP ranges. It means the request adds and removes more ranges than one request can, so the change has to be made over several requests.

```
BetaIPAllowlistTooManyChangesErrorDetails
  added: number
  error_code: "ip_allowlist_too_many_changes"
  max_changes: number
  removed: number
```

`added` and `removed` count the ranges the request adds and removes, and `max_changes` is the most changes one request can make.